A field events planner shares a spreadsheet with colleagues who keep moving columns around, and every reshuffle breaks the automation that reads it. Anthropic's field events sheet had the same trouble: Adam Ward wrote on August 24, 2026 that its columns had been rearranged three times in six weeks. His team adjusted the prompt for their Claude Code sales digest so that every run opens by reading the sheet's header row and verifying the column map, meaning which column holds which data, before composing anything. They also stopped referring to columns by position. Instead of hard-coding "look at Column C," the instruction became something like, "Look at the column with the event URL." Ward classed this as a data problem, noting how hard marketers find it to maintain a single source of truth.